**Tunnel hostnames and the four OAuth destinations**

Tunnel hostnames, such as `auth.abc123.tunnel.anthropic.com`, accept connections from Claude and from nothing else. For OAuth sign-in to a tunneled MCP server in Claude Enterprise, that makes them valid for the three destinations that Claude calls: the metadata, the token endpoint, and any dynamic client registration endpoint. Each of the three must be on a tunnel hostname or be public. The fourth destination, the authorization endpoint, is loaded by the member's browser. It can't use a tunnel hostname and has to be public or on a corporate network that the device is on.